The Roam Research connector, which links Claude to graphs in the note-taking tool Roam Research, gives Claude read and search access to several kinds of content: pages, blocks, daily notes, comments and backlinks. Beyond reading and searching, it allows Claude to query the graph in two ways, through structured queries and through Datalog queries, both of which run across the user's graph.